A university student needs to get from her campus city to her family's town for a holiday on a particular date, and she has no idea which train makes sense.

Her question is the one that the `plan-train-journey` skill of the RailCore plugin is written for. RailCore is a Claude marketplace plugin for Indian Railways, and this skill plans a train journey between two places on a date using RailCore. Its description says to use it when someone asks which train to take, or how to get from one Indian city or station to another by train. With RailCore added to Claude, the student names her starting point, her destination and her travel date, and asks which train to take. Either end of the trip can be given as a city or as a station.